**Q:** After I attached our AWS KMS key, Access Transparency was on for the workspace. I never enabled it. Bug? And where's the off switch?

**A:** That is expected behavior, and there is no off switch. On Claude Platform on AWS, attaching a customer-managed encryption key (CMEK) to a workspace also turns on Access Transparency for that workspace, unless it was already on. Access Transparency can't be turned off. Detaching the key isn't an option either, because an attached key can't be removed or replaced.

The two features are linked before you attach as well: the Compliance API should be on and Anthropic should have approved your organization for Access Transparency, or Anthropic can refuse to attach the key.